# Code review: page-supplied strings in a `browser_state` block

This Python function belongs to an application that executes calls for the Claude API's browser use tool (`browser_toolset_20260801`). It builds one entry for the `tabs` list of a `browser_state` block, which is how the application reports open tabs. Its arguments come from the application's own browser automation.

```python
def tab_entry(tab_id, page_title, page_url):
    title = page_title.replace("\\", "\\\\").replace('"', '\\"')
    return {"tab_id": tab_id, "title": title, "url": page_url}
```

**Remove the title escaping.** The API escapes double quotes and backslashes in titles when it renders them, so this title reaches Claude double-escaped. Truncating or dropping a suspicious title remains worthwhile, and that logic should replace the `replace` calls.

**Sanitize `page_url`.** Tab URLs are rendered verbatim. Titles and URLs both originate in the page and become text that Claude reads, which makes them a prompt-injection surface. This function passes the URL through untouched.

**Enforce the limits.** Each `tab_id`, `title`, and `url` may be at most 4,096 characters, and `tab_id` can't be empty. None of the three may contain control characters (newlines included) or Unicode line or paragraph separators. Nothing here checks for a long URL or a newline in a title. The caller also has to keep the block within 100 tabs and 200 state changes.

**Don't treat the limits as protection.** The API's length and character rules are a minimum, not a defense. A short, single-line title can satisfy them and still contain injected instructions.

**Review download reporting too.** A download entry in `state_changes` has `url`, `path`, and `error` values that also render into Claude's text. The API quotes and escapes them as it does titles, and they should be handled as untrusted.